An urgency sentence is one of two prompt additions that Anthropic tested together to make a Claude Opus 5.5 agent on the Claude API aware of time; the other is an elapsed-time clock. The sentence closes the task in the agent's first `user` message, separated from it by a blank line:

```
<task text>

Time matters here: do not spend time that can be avoided, and the earlier a correct result is obtained, the better.
```

When a lead agent starts helper agents, the same wording also ends the brief that each helper receives.